# Reading silence in Claude Tag

Claude Tag responds to `@Claude` mentions in Slack, and a missing answer can take several forms that call for different responses.

The mildest form is partial silence. Claude has reacted to the message, or a working indicator sits under the thread (an "is thinking…" line in a DM), but no text has arrived. This usually means that Claude is still working and that the message got through.

Total silence, with no reaction and no reply, calls for three ordered checks: is the Claude app installed in the workspace, is Claude a member of the channel, and is Claude Tag turned on for that channel? Autocomplete settles the first question. Someone who starts typing `@Claude` in any channel should be offered a Claude app marked with an app badge. If nothing is offered, or only a person named Claude, the app is missing and the Claude admin must set it up. That admin, who manages the organization's Claude account at claude.ai, can also say which app to use when more than one appears.

Silence that survives all three checks is escalated according to its reach. A single silent channel is a matter for the Claude admin. An entire silent workspace or Enterprise Grid goes to whoever administers Slack, because a Slack admin is usually needed for the repair.

Silence can also be selective, with Claude answering one person in a channel and not a teammate. The teammate should then mention `@Claude` and report the exact reply text, which serves as the diagnosis. Wording about permissions or access shows that the organization restricts use through the member access setting. Getting nothing back is unusual in this case, and the Claude admin should be given the exact channel and person.